**Q: I turned on prompt caching for my Claude agent expecting it to feel faster. The bill dropped but users wait about as long as before. Did I break something?**

Probably not. Prompt caching stores the repeated start of a prompt (the prefix) so later calls skip reprocessing it, and short tasks have little to skip. The Claude Cookbook's latency eval, published November 2, 2026, saw this on Opus 5.5 at medium effort. Caching cut cost per task by 85%, from about $0.25 to about $0.04. Accuracy went from 99.0% to 98.4%, which was not a significant change. The p90 time to first token moved from 0.70s to 0.69s and p50 time to last token from 6.1s to 6.2s, both within run-to-run noise. Those tasks averaged 3.5 calls on prompts of about 17,000 tokens.